Claude Cowork shortened Mercado Libre's monthly financial close by a third and improved internal reporting, according to Anthropic's case study. It also let the finance team preview the close on demand instead of waiting for month end. As a result, the team spotted shifts such as rising costs sooner and reacted faster.